**Q: What actually happens if I loosen the AI bulk-review trust setting in corporate-legal?**

It changes how much of the extraction output gets quality-checked. The `/corporate-legal:customize` skill, in the corporate-legal plugin of Anthropic's anthropics/claude-for-legal repository, gives an example in which AI bulk-review trust moves from "check every row" to "spot-check 10%". With that change, the `/ai-tool-handoff` skill will QA a 10% sample rather than every extraction. The trust level is one of the M&A module settings in the practice profile, where it is associated with Luminance / Kira. As with other edits, the customize skill tells Claude to explain this downstream effect and get confirmation before writing the new value.